Technical writers at a software company want Claude to look through repositories while they draft guides. Their manager has been adding "don't change anything" to every prompt and would like something firmer.

The firmer control in Claude Desktop on 3P (third-party) is the boolean `readOnly` on the GitHub entry in `managedMcpServers`. With it set, the connector offers only read tools. The GitHub server registers no write tools at all, so the restriction no longer depends on how a prompt is worded or on someone declining an approval.

```json
{
  "name": "github",
  "server": "github",
  "clientId": "<oauth-app-client-id>",
  "readOnly": true
}
```

The setting also holds when `clientId` is left out and Claude uses a person's GitHub CLI sign-in, since that access stays within `toolsets`, `readOnly` and `toolPolicy`.